**Citations for a stored handbook: is that something I switch on at upload time? I can't see where it would fit in `client.files.upload()`.**

You enable citations in the Messages API request that uses the file. With Claude's Files API, the upload gives you an ID, and the `document` content block that carries that ID as `file_id` also takes the citations setting. In Python, the block for your handbook looks like this:

```python
{
    "type": "document",
    "source": {"type": "file", "file_id": uploaded.id},
    "citations": {"enabled": True}
}
```

Put it in the user message's `content` list next to your text question when you call `client.messages.create()`. Note that `citations` sits beside `source`, at the top level of the block. The field is optional, so include it in each request where you want citations. `client.files` works without a beta header from SDK 0.124.0 on.